**First eval ever here. I've got Claude's completions saved in a list. Do I feed them straight to the grader, or is there a step in between?**

Look at them first. The Claude Cookbook recipe "Building evals" (March 3, 2024) prints three things together for every item before any grading happens: the input, the golden answer (the reference that the output gets compared to) and Claude's output. In Python, for its leg-counting eval:

```python
for output, question in zip(outputs, eval, strict=False):
    print(
        f"Animal Statement: {question['animal_statement']}\nGolden Answer: {question['golden_answer']}\nOutput: {output}\n"
    )
```

One printed item reads:

```
Animal Statement: The animal is a snake.
Golden Answer: 0
Output: 0
```

The recipe repeats this quick look in its open-ended eval, printing `question['question']` as the input.